"Do we need a new secret in the vault?" a DevOps lead at a parking-payments app asks before a migration. Their exporter calls `/v1/organizations/usage_report/messages` and `/v1/organizations/cost_report`, the legacy Usage and Cost API, over raw HTTP.

No new secret is needed. The Usage and Cost Analytics API accepts the same credential and the same `anthropic-version` header. Because the new API is in beta, each call also needs `anthropic-beta: analytics-usage-cost-2026-08-24`, a header the legacy endpoints never asked for.

```bash
curl --globoff "https://api.anthropic.com/v1/organizations/analytics/usage?\
starting_at=2026-09-01T00:00:00Z&\
ending_at=2026-09-08T00:00:00Z&\
group_by[]=model" \
  -H "anthropic-version: 2026-10-21" \
  -H "anthropic-beta: analytics-usage-cost-2026-08-24" \
  -H "x-api-key: $ANTHROPIC_API_KEY"
```

Much of the vocabulary survives as well: `starting_at` and `ending_at`, the `[]` suffix on array parameters such as `group_by[]`, the pagination field names, and the token and cost field names. The SDK and the `ant` CLI add both headers automatically.